**How to smoke-test the copilot-kit-ag-ui server without an Anthropic account**

The copilot-kit-ag-ui demo, a Claude Managed Agents finance assistant in Anthropic's claude-quickstarts repository, can be exercised with no credentials and no provisioned agent. Stub IDs are enough for the server to boot and serve everything apart from a live agent turn. These steps follow the demo's `verify` skill for Claude Code.

1. Install the dependencies and build. The build has to come before the probes, because the server turns on static serving only when the `web/dist` directory exists.

   ```sh
   npm install && npm run build
   ```

2. Start the server on port 8799, with placeholder values for the API key, the environment ID, the agent ID and the agent version.

   ```sh
   ANTHROPIC_API_KEY=sk-ant-test ANTHROPIC_ENVIRONMENT_ID=env_x \
     ANTHROPIC_AGENT_ID=agent_x ANTHROPIC_AGENT_VERSION=1 PORT=8799 npm start
   ```

3. Request the root path with `GET :8799/`. The response should be the built `web/dist/index.html`. The server has no SPA catch-all, meaning no fallback route that hands the single-page app to every URL, so a path that it does not know returns 404.

4. Request `GET :8799/api/copilotkit/info`. This endpoint lists the registered agents. Reading the list confirms the agent id and the class registration, and it does so without an Anthropic API call, which makes it usable while the key is only a placeholder.

If step 3 returns no page, check whether `npm run build` ran and produced `web/dist` before `npm start`.